**How do I switch on usage credits so Claude Code fast mode will work?**

The steps differ by plan. Usage credits allow billing beyond your plan's included usage, and fast mode on a subscription needs them on.

- **Pro, Max, or Ultra:** turn them on yourself in the **Usage credits** section of **Settings > Usage** on claude.ai. Running `/usage-credits` in Claude Code opens that page for you.
- **Team or Enterprise, with billing access:** enable them for the whole organization at **Organization settings > Usage**.
- **Team or Enterprise, without billing access:** run `/usage-credits`, which sends a request to your organization's admins.

Team and Enterprise organizations also need an Owner to enable fast mode itself.